**Q: I thought that once I registered a `cancel_order` tool, Claude would connect to my order system and cancel things itself. Isn't that how it works?**

No. With client-side tools, Claude only requests a tool call, and your own code carries it out. In the Claude Cookbook customer service agent recipe (April 3, 2024), ordinary Python functions written by the developer execute `get_customer_info`, `get_order_details` and `cancel_order`, and the program sends each result back through the Claude API.

The recipe has no real data behind those functions. They use hard-coded synthetic records, such as customers C1 and C2 and orders O1 and O2. For a real deployment, you would rewrite the functions to work with your actual customer database and order management system.